**"Give AI the context and goals it needs"**

"Give AI the context and goals it needs" is the second part of AI Fluency for Scientists, a beta Claude Academy course. Its premise is that AIs tend to answer generically unless they have context about your work. It shows what an AI must know to be helpful and how to make that context persist between sessions. Learners come away with Claude already knowing their research, methods and goals, plus five experiments to try.